A plugin id in Claude Code has the form `plugin@marketplace`, as in `my-plugin@my-marketplace`. Both parts follow one naming rule. The allowed characters are the letters a-z and A-Z, digits, ".", "_" and "-", and the first character must be a letter or a digit. The part after `@` identifies the marketplace, the catalog the plugin is installed from, and its value is set by the `name` field in that marketplace's `marketplace.json`.